`cleanupPeriodDays` chooses how many days Claude Code keeps transcripts before deleting them, and it can go in any settings file: user, project, local or managed. A separate key, `desktopSessionCleanupPeriodDays`, sets an age limit in days for transcripts from Claude Desktop's Code tab. The desktop key has a narrower scope and is allowed only in user settings (`~/.claude/settings.json`) or the managed settings an organization deploys.